An iOS app built on the Zoom Video SDK can join sessions without holding the SDK key or secret. The backend alone keeps those two credentials and generates a short-lived token, and the app joins with that token and the user's identity. Keeping the key and secret on the backend only is an instruction from the Zoom plugin's iOS Video SDK skill, found in Anthropic's knowledge-work-plugins GitHub repository.